A music production plug-in lets users control a mixing desk by chat. It has about 140 operations, each defined for strict tool use on the Claude API. On Claude Opus 5.5, the developer sorted them into bundles of 20, guessed which bundle a message needed, and sometimes guessed wrong.

Moving to Claude Opus 5.6 removes the need for bundles. Its schema complexity limits are higher: one request can have 256 strict tools, against 20 on Claude Opus 5.5. All 140 operations fit in a single request.

Before the move, the developer checks two things. Claude Opus 5.6 returns a 400 error for most keywords outside JSON Schema, such as `nullable`, so those must be removed or replaced. The full tool list should also go into new conversations, because changing the tools ahead of a thinking block that is sent back returns a 400 error by default.